**Opus and Sonnet models with `effort` on the Claude API**

The `effort` parameter, which sets how many tokens Claude spends responding, has one model list on the Claude API that serves both the Messages API and Managed Agents. Its Opus and Sonnet entries are:

- Opus: Claude Opus 5.6, Opus 5.5, Opus 5, Opus 4.8, Opus 4.7, Opus 4.6 and Opus 4.5
- Sonnet: Claude Sonnet 5.6, Sonnet 5.5, Sonnet 5 and Sonnet 4.6

Other platforms, such as Amazon Bedrock, have separate lists.